Administrators who chose API-key authentication for Claude Desktop on 3P (third-party) with Microsoft Foundry need a key to put in the managed configuration, and those who chose another approach skip this step. The key comes from the Microsoft Foundry portal. With the **New Foundry** toggle switched on, navigate to **Build > Models** and open the Claude deployment. On its **Details** tab, the value to copy is labeled **Key**.